**Resizing knitting patterns on a newer model**

Stitch counts have to add up, so the developer of a knitting pattern resizer turned reasoning on long ago with `thinking: {"type": "enabled"}`. He now points the app at Claude 4.7, and each request comes back as a 400 `invalid_request_error`:

```text
"thinking.type.enabled" is not supported for this model. Use "thinking.type.adaptive" and "output_config.effort" to control thinking behavior.
```

The `enabled` type selects extended thinking, and Claude 4.7 and later models don't support it. On these models the Claude API offers adaptive thinking, selected with the `adaptive` type, and thinking behavior is controlled with that type together with the effort level in `output_config.effort`. His request needs these two fields in place of the old one:

```json
{
  "thinking": {"type": "adaptive"},
  "output_config": {"effort": "high"}
}
```